**Q: What did Zendesk actually build with Claude?**

Zendesk built a way for its customers to create their own custom AI agents for the parts of service work that are specific to their business, and those agents run on Claude. Zendesk is a large North American software company that provides AI for customer and employee service. According to Anthropic's Zendesk case study, the custom agents went from zero to 1 million executions in the first seven weeks of early access. An execution is one run of an agent, so the figure means the agents ran 1 million times during that period.